**Compliance API: availability and access level**

The Compliance API, the endpoint that serves audit events in Claude for Government, is available by default to every Claude for Government organization. It is read-only: callers can retrieve events about administrative activity but cannot modify anything through it. As a result, a Compliance API key that is compromised gives its holder no way to change anything in the organization.